**Q: I've used Terraform for years and want to know precisely what moves `updated_at` on items from `anthropic_telemetry_destinations`. Which changes count?**

In the Anthropic Terraform provider, `updated_at` is the time of the last change to a telemetry destination's configuration or state. The details are these:

- Changes to `delivery_health`, the destination's most recent delivery results, don't change it.
- An update that sets a header value always changes it, even when the value is the same as before.
- Adding or removing a single workspace on the destination's list doesn't change it.
- An update that changes the list does change it.

A new timestamp can therefore come from setting an identical header value again.